**The projected cost of my Claude eval came in over budget. What are my options besides cancelling it?**

There are three levers for bringing down the cost of a Claude eval run:

1. **Switch the judge to a cheaper model.** In a model-graded eval, the judge's input and output tokens are part of every case's cost.
2. **Cache more aggressively.** Cache writes and cache reads are priced separately from base input, so cache state affects the total.
3. **Trim to the discriminating cases.** Rank the cases from the pilot run by how much signal they carry and keep the top K, since cases that always pass or always fail reveal nothing from round to round.

If trimming changes the case count, or the rep count changes, present the revised estimate for approval before running.